**Code review: a Poll for Work script for Claude Platform on AWS**

A teammate submitted this script, which polls the work queue of a self-hosted sandbox environment through the beta Poll for Work endpoint:

```bash
curl "https://aws-external-anthropic.$AWS_REGION.api.aws/v1/environments/$ENVIRONMENT_ID/work/poll?block_ms=5000&reclaim_older_than_ms=5000" \
    -H 'anthropic-version: 2026-10-21' \
    -H 'anthropic-beta: managed-agents-2026-04-01' \
    --aws-sigv4 "aws:amz:$AWS_REGION:aws-external-anthropic" \
    --user "$AWS_ACCESS_KEY_ID:$AWS_SECRET_ACCESS_KEY" \
    -H "x-amz-security-token: $AWS_SESSION_TOKEN"
```

**Comment 1.** `block_ms=5000` is out of range. The parameter controls how long the request waits for work, and it must be 1 to 999 milliseconds. Dropping it would make the poll non-blocking, so pick a valid value if you want the request to wait.

**Comment 2.** `reclaim_older_than_ms=5000` repeats the default. Unacknowledged work items older than 5000 ms are reclaimed even when the parameter is absent. Keep it only for another threshold, which can be as low as 1.

**Comment 3.** The SigV4 signing and session token are right, but the standard AWS form of this call also sends `anthropic-workspace-id`.

**Comment 4.** Consider the optional `Anthropic-Worker-ID` header. It uniquely identifies the worker that is polling, and it is used to track aggregated environment-level work metrics in Console.

**Comment 5.** Confirm that the script is needed, because the pre-built environment worker in the SDKs and CLI already calls this endpoint automatically.

The revised version, where `$WORKER_ID` is a variable holding the worker's unique identifier:

```bash
curl "https://aws-external-anthropic.$AWS_REGION.api.aws/v1/environments/$ENVIRONMENT_ID/work/poll?block_ms=999" \
    -H 'anthropic-version: 2026-10-21' \
    -H 'anthropic-beta: managed-agents-2026-04-01' \
    --aws-sigv4 "aws:amz:$AWS_REGION:aws-external-anthropic" \
    --user "$AWS_ACCESS_KEY_ID:$AWS_SECRET_ACCESS_KEY" \
    -H "x-amz-security-token: $AWS_SESSION_TOKEN" \
    -H "anthropic-workspace-id: $ANTHROPIC_AWS_WORKSPACE_ID" \
    -H "Anthropic-Worker-ID: $WORKER_ID"
```